**Design note: how Claude Code limits runs of credential commands**

Two Claude Code settings run a user-supplied command to renew credentials, and each has its own rules for when a run happens.

**`awsAuthRefresh` checks first.** This setting names a command, such as `aws sso login`, that refreshes the `.aws` directory when Claude Code's Amazon Bedrock credentials stop working. The command runs only after a check of the current credentials against STS fails. Claude Code then reads the refreshed directory.

**Concurrent failures share one run.** Separate terminals or IDE windows can fail the STS check at the same moment. When those processes use the same command and credentials, one of them runs the command and the others wait for that run. The wait has a limit: after 60 seconds with a request pending, a process runs the command itself. To turn off this coordination, set `CLAUDE_CODE_DISABLE_AUTH_REFRESH_LOCK` to `1`.

**`apiKeyHelper` caches.** This setting names a command whose output is the credential sent with model requests. Its output is cached for five minutes by default, and `CLAUDE_CODE_API_KEY_HELPER_TTL_MS` changes the interval.

**One `apiKeyHelper` trigger covers cloud providers behind a gateway.** In v2.1.318 or later, a request through an LLM gateway that fails with `401` causes a rerun when you have set `CLAUDE_CODE_SKIP_VERTEX_AUTH` (Google Cloud's Agent Platform), `CLAUDE_CODE_SKIP_ANTHROPIC_AWS_AUTH` (Claude Platform on AWS), or `CLAUDE_CODE_SKIP_MANTLE_AUTH` (Amazon Bedrock Mantle). A `403` doesn't set off this trigger. It applies only while the helper's output is the credential Claude Code sends and `ANTHROPIC_AUTH_TOKEN` is unset.